**My understanding is that Anthropic's 2026 agents report says agentic systems raise the bar on security and compliance for the models themselves. Correct?**

Yes. In The 2026 State of AI Agents Report, Anthropic argued that the shift toward automated workflows and multi-step agentic systems fundamentally changes what organizations require from AI. It named three requirements for models. They need to be secure when handling proprietary data, they need to be compliant with industry regulations, and they need to be robust against adversarial attacks, with jailbreaks given as the example. Anthropic presented these as a consequence of organizations moving to agents, meaning AI systems that make decisions and act autonomously.